**Writing an absolute path in a Claude Code permission rule**

To point a `Read` or `Edit` rule at an exact location on the filesystem, such as `/tmp/scratch.txt`, begin the pattern with two slashes. Copying the path as it is, with only one slash, makes Claude Code resolve it from the settings source that defines the rule, so the rule misses the intended file. The `//path` form is the one that starts at the filesystem root, as this allow rule for editing `/tmp/scratch.txt` shows:

```json
{
  "permissions": {
    "allow": [
      "Edit(//tmp/scratch.txt)"
    ]
  }
}
```